**Spot the faulty assumptions: an unattended Managed Agents job in C#**

A developer configures a Claude Managed Agents agent (beta, C# SDK) that edits code and needs no web access. The code is sound. Three of the beliefs noted beside it are not.

```csharp
var environment = await client.Beta.Environments.Create(new()
{
    Name = "my-dev-env",
    Config = new BetaCloudConfigParams { Networking = new BetaLimitedNetworkParams() },
});

var toolset = new BetaManagedAgentsAgentToolset20260401Params
{
    DefaultConfig = new() { PermissionPolicy = new BetaManagedAgentsAutoPolicy() },
    Configs =
    [
        new BetaManagedAgentsWebFetchToolConfigParams { Enabled = false },
        new BetaManagedAgentsWebSearchToolConfigParams { Enabled = false },
    ],
};
```

*Belief 1: "With `auto`, nothing ever waits for me."* `BetaManagedAgentsAutoPolicy` selects the `auto` permission policy, under which a toolset call can pause for approval. The application answers such a call from the loop that reads the session's streamed events. If no person is watching the run, the answer should be to deny; allowing every paused call is never the right rule.

*Belief 2: "The custom tool I add later inherits this policy."* A custom tool, declared with `BetaManagedAgentsCustomToolParams`, executes without approval unless the developer gives it a `PermissionPolicy` of its own.

*Belief 3: "I should fill in every network option to be safe."* `BetaLimitedNetworkParams`, assigned to `Networking` in the cloud configuration, gives the environment limited networking. Its `AllowedHosts`, `AllowPackageManagers` and `AllowMcpServers` settings are for jobs that need them and should otherwise stay unset.

One belief holds up: disabling web fetch and web search is right here. Those two tools should be switched on only when the job requires the web.